**I'm writing a thin HTTP wrapper for Claude Managed Agents and stubbed out create, read, update and delete for agents. Does that cover everything?**

Drop the delete stub and add three others. The beta Managed Agents API (header `anthropic-beta: managed-agents-2026-04-01`) exposes six operations for agents, which are saved agent configurations:

```
GET  /v1/agents                       ListAgents
POST /v1/agents                       CreateAgent
GET  /v1/agents/{agent_id}            GetAgent
POST /v1/agents/{agent_id}            UpdateAgent
POST /v1/agents/{agent_id}/archive    ArchiveAgent
GET  /v1/agents/{agent_id}/versions   ListAgentVersions
```

Your wrapper is missing list, archive and version listing. Updates use `POST` on the agent's own path. No endpoint deletes an agent. Archiving is how you retire one, and it is permanent: the agent turns read-only, new sessions cannot reference it, and it cannot be unarchived.